**Q: Planning a long-running agent on Bedrock with Claude Fable 5.2. Can I count on compaction? And what's the story with async tools?**

Don't count on compaction for that pairing. In general, compaction and context editing are in beta on all five platforms: the Claude API, Claude Platform on AWS, Amazon Bedrock, Google Cloud Vertex AI and Microsoft Foundry. However, the docs list neither Claude Fable 5.2 nor Claude Mythos 5.2 on Bedrock for on-demand, background or keep-tail compaction.

Async tools are generally available on all five platforms and work for custom tools only. Since Bedrock serves Claude Fable 5.2 on its `bedrock-runtime` endpoint only, general Bedrock availability doesn't settle what this model supports, so check that endpoint's page for what it lacks.